**`SpawnOptions` and `SpawnedProcess`**

`SpawnOptions` and `SpawnedProcess` are the two types behind the TypeScript Agent SDK's `spawnClaudeCodeProcess` option for custom process spawning. `SpawnOptions` is what the custom spawn function is passed. `SpawnedProcess` describes the process it starts: `stdin`, `stdout`, the read-only `killed` and `exitCode`, a `kill(signal)` method, and `on`, `once` and `off` for the `"exit"` and `"error"` events. Node's `ChildProcess` already satisfies that interface.

```typescript
interface SpawnOptions {
  command: string;
  args: string[];
  cwd?: string;
  env: Record<string, string | undefined>;
  signal: AbortSignal;
}
```